**Setup's output on Docker Compose: files and final log line**

On Docker Compose, the setup component of a Claude Enterprise MCP tunnel produces two things in the `data/` directory: its certificate authority (CA) and the server certificate for the proxy. If `data/` already holds a CA, setup keeps that one. The component is run from the deployment directory of the first host, and its log closes with the line `init completed successfully`.